A freight insurer's claims tool stopped answering Claude shortly after an admin tidied up old certificates. Every request now ends in a handshake failure, and the developer suspects that the wrong one was removed.

When the proxy of an MCP tunnel in Claude Enterprise logs `tls handshake failed` for each request, one possible cause is a certificate authority (CA) that isn't active on the tunnel. To test this, the developer prints the CA fingerprint and compares it with the entries under **Certificates** on the tunnel's page. An Owner opens that page from **Organization settings > Tunnels** in claude.ai.

The next step depends on the result:

- **The organization's own CA was never added:** ask an Owner to add it to the tunnel.
- **The CA was revoked or has expired:** replace the tunnel's CA.